The `compaction` block is the entire content of a successful on-demand compaction response on the Claude API (beta `compact-2026-09-04`). Exactly one such block comes back, it is signed, and no other content accompanies it. The response reports `stop_reason: "compaction"`. An application that sent `"compaction": {"type": "summarize"}` can therefore read that single block as the summary of the messages it submitted.